**Spelling sheet: where the model, tools, and iteration cap go in four SDKs**

The tool runner (beta) is the Claude SDK helper that loops over Messages API calls and runs tools on Claude's behalf. Every language needs the same inputs, but the names and nesting differ. The iteration cap below is the option that bounds the loop.

| SDK | Entry point | Tools | Iteration cap |
|---|---|---|---|
| PHP | `$client->beta->messages->toolRunner(...)` | `tools: [$getWeather]` | `maxIterations: 10` |
| Java | `client.beta().messages().toolRunner(...)` | `.addTool(getWeather)` | `.maxIterations(10L)` |
| Go | `client.Beta.Messages.NewToolRunner(...)` | `[]anthropic.BetaTool{getWeather}` | `MaxIterations: 10` |
| C# | `client.Beta.Messages.ToolRunner(...)` | `[getWeatherTool]` | `maxIterations: 10` |

**PHP** is flat. All inputs are camelCase named parameters: `maxTokens`, `messages`, `model` (for example `Model::CLAUDE_OPUS_5_6`), `tools`, and `maxIterations`. That casing carries over to `getParams()` and `setMessagesParams()`, so the key there is `'maxTokens'`.

**Java** nests two builders. The outer `ToolRunnerCreateParams.builder()` takes `.initialMessageParams(...)` and the cap. The inner `MessageCreateParams` builder holds `.model(...)`, `.maxTokens(...)`, `.addUserMessage(...)`, and the tools. The result is a `BetaToolRunner`.

**Go** puts the tool slice first. The second argument, `anthropic.BetaToolRunnerParams`, contains `BetaMessageNewParams` and the cap. A plain `for` loop calls `message, err := runner.NextMessage(ctx)`, deals with a non-nil `err`, and breaks once `message == nil`, because the conversation has then finished.

**C#** uses three arguments in sequence: a `MessageCreateParams` with `Model`, `MaxTokens`, and `Messages`, the tool list, and the cap. Messages arrive through `await foreach (var message in runner)`. If that loop manages history itself, it should `continue` with state untouched whenever `message.StopReason != "tool_use"` or `TryPickToolUse` yields no block, which lets the runner exit normally.